**Modifying retention settings on Claude Enterprise**

Retention settings on a Claude Enterprise plan control how long chat and project data is stored, and an Owner or Primary Owner can modify them. When modified settings are saved, any data that falls outside the new retention period is deleted immediately. The deletion is permanent, and the data cannot be recovered, so the new period should be checked before the change is saved.